**Admin here. I put a `hostPattern` source in `extraKnownMarketplaces` and Claude Code won't load it. Where does it belong?**

It belongs in a policy list. Four marketplace source values are valid only in `strictKnownMarketplaces` (the allowlist) and `blockedMarketplaces` (the blocklist): `hostPattern`, `pathPattern`, `skills-dir`, and the `owner/*` form of `repo`. In `extraKnownMarketplaces`, a `hostPattern`, `pathPattern`, or `skills-dir` source fails to load with `Unsupported marketplace source type`.

Both `hostPattern` and `pathPattern` are regular expressions, and Claude Code tests them against a source before fetching from it. `hostPattern` matches the host of `github`, `git`, and `url` sources, while `pathPattern` matches the `path` of `file` and `directory` sources.